**Q: Am I right that Anthropic's piece on its Growth Marketing team belongs to a series, and that its argument is about cutting repetitive work?**

Yes on both counts. The article, dated January 26, 2026, is part of the "How Anthropic uses Claude" series and told readers to stay tuned for more stories. It argued that an opportunity is developing for teams that adopt tools like Claude Code to spend less time on repetitive execution and more time on the things that matter to their job. Its main example was growth marketer Austin Lau, whose Claude Code workflows cut ad creation time from 30 minutes per ad to 30 seconds.